**I'm curious how Syracuse University actually helps professors rethink grading and exams around AI. Is there a program, and is there any sign that it helps?**

Jeff Rubin, Senior Vice President and Chief Digital Officer at Syracuse University, pointed to the university's educational series. In Anthropic's customer Q&A about Syracuse's rollout of Claude, he said that faculty have to be shown how to change assessment in the age of AI, and that this is where the series comes in. As for results, Rubin spoke from his own teaching: he said he had changed assessment in his own classes, and his verdict was that "it works." That judgment is Rubin's own, given while answering a question about AI and cheating.